If a Claude app reaches Claude through Amazon Bedrock, the eval runner written for it uses Bedrock's client class and Bedrock's model-ID format, and so does any judge call that has a model grade outputs. The same matching applies to apps on Vertex AI, Foundry, Claude Platform on AWS and the first-party Anthropic API. This is why one of the first things to identify in the app's code, before writing eval code, is its provider.